# Decision guide: which artifact activity answers your question

The Compliance API endpoint GET `/v1/compliance/activities` spreads artifact events over several activity types. Choose the type by the question you are asking, then pass it in the `activity_types[]` filter.

**When did an artifact made in a chat become publicly viewable?** Use `claude_artifact_published`. It logs the publication of a new artifact version, and for a chat-created artifact that publication is what made it public.

**Who changed an artifact's access settings, and to what?** Use `claude_artifact_sharing_updated`. Publish activities don't cover access changes. The sharing activity names the artifact in `claude_artifact_id` and the version in `claude_artifact_version_id`, and its `audience` array holds the artifact's own sharing audience after the update.

**Did someone share or unshare a folder?** Look for `role_assignment_granted` and `role_assignment_revoked`. Changes people make to a folder's sharing appear as these activities on the folder.

**Was an artifact or a folder moved?** Moves are logged as `claude_artifact_moved` and `claude_artifact_folder_moved`.

**Which published artifact was deleted or unpublished?** Use `claude_published_artifact_deleted` and read the string in `claude_published_artifact_id`. One artifact can have several of these activities, for example when its deletion is retried.

A request for publishes and sharing changes together looks like this:

```
GET /v1/compliance/activities?activity_types[]=claude_artifact_published&activity_types[]=claude_artifact_sharing_updated
```

`activity_types[]` cannot be combined with `exclude_activity_types[]`. Keep paging until `has_more` is `false`, since a page can hold fewer than `limit` activities.